A project in Claude Cowork keeps an agenda format and prep preferences attached from one week-ahead prep run to the next. For someone who does this prep every week, the project should be created from the parent folder, meaning the folder that holds the dated Week-of-<date> folders. With `Planning / Week-of-2026-04-27` as the working folder, that parent is `Planning`.